# How to take a new feature through privacy-legal and product-legal

Two plugins in Anthropic's Claude for Legal repository, `privacy-legal` and `product-legal`, have agents relevant to a new product feature. One possible order follows, and an attorney reviews each draft.

1. Triage the processing activity with Privacy Triager. It gives one of three outcomes: a Privacy Impact Assessment (PIA) is needed, a mandatory GDPR DPIA (data protection impact assessment) is needed, or the activity can proceed.
```
/privacy-legal:use-case-triage
```
2. If a PIA is called for, PIA Generator writes it in house format for the new feature or activity.
```
/privacy-legal:pia-generation
```
3. Where a data processing agreement (DPA) is involved, DPA Reviewer checks it against the playbook, from the controller's side or the processor's.
```
/privacy-legal:dpa-review
```
4. Run Launch Reviewer to measure the launch against the team's risk calibration, and Marketing Claims Checker to flag copy that should be substantiated, reframed or cut.
```
/product-legal:launch-review
/product-legal:marketing-claims-review
```

Three privacy agents handle work that can arise later. DSAR Responder (`/privacy-legal:dsar-response`) drafts acknowledgments and substantive responses to data subject access requests within statutory timelines. Privacy Reg Gap Checker (`/privacy-legal:reg-gap-analysis`) diffs a new or changed regulation against current privacy policy and practice. Privacy Policy Monitor (`/privacy-legal:policy-monitor`) looks through saved PIAs, DPA reviews and triage results for policy drift.